**One needs a folder, the other does not**

A mobile-game studio wants its Claude Managed Agents helper to have a reusable procedure for summarizing pull requests and a place to keep notes. The developer drafts both as loose files, `skills/pr-summary.md` and `memory_stores/notes.yaml`, and asks whether the layout is right.

Half of it is. The Anthropic CLI's `ant apply` (`ant` 2.18.0 or later) takes a memory store as a single file, so `notes.yaml` can stay. A skill is a directory with `SKILL.md` at its root, so the draft has to move:

```
skills/pr-summary/SKILL.md
memory_stores/notes.yaml
```

An agent file refers to the skill directory by a path relative to itself, `skills: [../skills/pr-summary]`. When the agent file is passed, `ant apply` also applies what it references, in dependency order, and fills in the IDs.